Marcus is a freelance translator with his own Pro subscription. A friend at a large company told him that she had to wait for an owner's approval before Claude would answer questions in her Claude Academy courses. He has no admin to ask and wonders whether he is shut out.

His friend ran into Claude in Academy, an organization setting on Team and Enterprise plans. That setting doesn't apply when someone signs in to Claude Academy with a personal Claude account. On the individual plans, Free, Pro, and Max, a person can use Claude in Claude Academy without an admin turning anything on. Marcus simply signs in with his Claude account. One thing to keep in mind: each question he asks there counts toward his plan's usage.